**GraalVM native images and user profile enforcement in Java**

A Java application that calls the Claude API and is built as a GraalVM native image (a native executable compiled ahead of time) gained client support for that build style on 2026-10-21. Code that works with user profiles gained enforcement status, actions and a filter in the same release. Both changes shipped in version 3.1.0 of the Anthropic Java SDK, `anthropic-sdk-java`.